**Question:** Is the null-forgiving `!` banned in the Anthropic C# SDK? And is returning my list through a read-only interface enough to protect it?

**Answer:** No to both. The style notes in the SDK's CLAUDE.md put type safety first and call `!`, casting around the compiler, `object` or reflection, and raw JSON where typed models exist occasionally necessary. They are usually a sign that something should be restructured, for example by pattern-matching once and passing the validated value on.

A mutable collection exposed through a read-only interface can be cast back and changed. Wrap it instead, as `SseAggregator` does with `ReadOnlyDictionary`, or use the frozen collections that the models use.